The acceptable-scaffolds list in the math reference of Anthropic's `k12-lesson-differentiation` skill has five entries for below-level students. Sentence supports come first, for example "I know ____ and ____. The part I don't know is ____." Next are visual organizers matched to the mathematical concept, and manipulative or concrete prompts that bridge to the abstract task. Word banks are accepted for vocabulary, not for choosing the answer. The last entry is reduced complexity with an explicit transfer step: "Try with these first, then apply to the original problem."